**Anthropic's text watermark in Claude output**

Anthropic's text watermark marks text as AI-generated content. When a supported Claude model generates text, that text carries the watermark. Coverage depends on the model and the platform, and two Anthropic publications describe it. The support article "How Claude marks AI-generated content" lists the covered models and platforms. The news post "How Claude's text watermark works" supplies the background.

For a developer, much of what matters about the watermark is what it leaves alone. Watermarked output has the same meaning, quality, and readability that it would otherwise have. The watermark is not a string attached to the response: it contributes no extra tokens, and it places no hidden characters in the text. It also does not identify the API customer, because it holds no information about the developer or the developer's organization.

An existing Claude API integration needs no changes to its requests or to the code that processes responses. One caveat applies to developers who both rely on the watermark and set the sampling parameters `temperature`, `top_p`, or `top_k`. On Claude Opus 4.6, Claude Sonnet 4.6, Claude Opus 4.5, Claude Sonnet 4.5, Claude Haiku 4.5, and Claude Opus 3 (model access on request), those developers should leave all three parameters out of their requests.